An alarmed manager at a market research company forwards a screenshot: the internal dashboard says a single claude.ai project cost 86,400 dollars in November. The developer had displayed the number exactly as it arrived, with a dollar sign in front.

The real figure is a hundredth of that. In the Usage and Cost Analytics API's cost reports by project and project tag, in beta for Claude Enterprise organizations, amounts are decimal strings in cents. A row's `cost` object looks like this:

```json
"cost": {
  "currency": "USD",
  "amount": "86400.000000",
  "list_amount": "96000.000000",
  "requests": 3120
}
```

Here `amount` is $864.00 USD, and `list_amount`, the cost at list prices, is $960.00 USD. The dashboard has to parse each string as a decimal number and divide by 100 before it shows dollars. The `requests` field, by contrast, arrives as a plain number.